**Changing an Asana task's projects, followers and parent**

To see which projects hold an Asana task, a caller uses `GET /tasks/{task_gid}/projects`. Putting the task in another project takes a `project` (optionally `section` and `insert_before`/`insert_after`) sent to `addProject`, and taking it out sends `project` to `removeProject`. Followers, given as user gids in `followers`, go to `addFollowers` or `removeFollowers`. Anthropic's asana-api skill (claude-tag-plugins repository) lists all of these as POST actions under `/tasks/{task_gid}`. Re-parenting sends `parent`, with optional positioning, to the last of them:

```
POST /tasks/{task_gid}/setParent
```